An internal wiki for a theater company has a button that condenses the season's production handbook. Everyone who clicks it sends the same huge text, and the developer, working in plain cURL, wants Claude to reuse it. She can't see where in the JSON such an instruction would go.

Prompt caching on the Claude API handles this. She writes `system` as an array of text blocks, and the `cache_control` marker goes inside the block that holds the shared text:

```bash
curl https://api.anthropic.com/v1/messages \
  -H "Content-Type: application/json" \
  -H "x-api-key: $ANTHROPIC_API_KEY" \
  -H "anthropic-version: 2026-10-21" \
  -d '{
    "model": "claude-opus-5-6",
    "max_tokens": 16000,
    "system": [
      {"type": "text", "text": "<large shared prompt...>", "cache_control": {"type": "ephemeral"}}
    ],
    "messages": [{"role": "user", "content": "Summarize the key points"}]
  }'
```

The handbook replaces the placeholder text. It is the stable prefix, the part that doesn't change, so the marker belongs on its last block.